A one-time scheduled job in Claude Tag, meaning a routine that doesn't repeat, is disabled the first time it can't reach its GitHub repository. The reason appears on the routine's page, so look there to learn what went wrong. Recurring jobs are treated differently: they skip the run, retry on their next schedule, and disable themselves only after three consecutive failed runs spanning at least an hour.